# Questions and answers on plugin-dev's setup and tooling

The plugin-dev toolkit is Anthropic's collection of skills for developing Claude Code plugins.

**How is it installed?**
According to its README, `/plugin install plugin-dev@claude-code-marketplace` installs it from claude-code-marketplace. Someone doing development can point at the directory with `cc --plugin-dir /path/to/plugin-dev`.

**Which scripts belong to the end of the development workflow?**
The final stage, Test & Validate, relies on utilities from the hook-development skill, which deals with hooks, a plugin's event-driven automation. They are `validate-hook-schema.sh`, `test-hook.sh` and `hook-linter.sh`.

**Is there a script for agents?**
Yes, one: the agent-development skill includes `validate-agent.sh`. Alongside it are 3 reference docs, named agent-creation-system-prompt (taken from Claude Code), system-prompt-design and triggering-examples. Its 2 examples are agent-creation-prompt, for the AI-assisted workflow, and complete-agent-examples, which holds 4 full agents.

**Where is shell parsing of settings files explained?**
The plugin-settings skill covers it, with sed, awk and grep patterns for bash scripts. The same skill deals with atomic file updates and validation, and with gitignore and lifecycle management.

**What about a hook that should be active only temporarily?**
That topic also sits in plugin-settings, which describes temporarily active hooks using flag files and quick-exit.

**Which plugins does plugin-settings draw on for real usage?**
Its real-world examples come from the multi-agent-swarm and ralph-loop plugins.